**Q: New to Claude Managed Agents here. I switched on dynamic workflows for my agent. Is that all the setup, or do I need to tell it something too?**

Tell it when to use them. Enabling dynamic workflows (Managed Agents is in beta) gives the agent the ability to start runs, in which a workflow it writes puts many agents on a job. Always pair that setting with a system prompt line saying when to start one. In the Python SDK, 1.13.0 or later:

```python
agent = client.beta.agents.create(
    name="Contract Reviewer",
    model="claude-opus-5-6",
    system="You review contracts. When you're asked to review more than a few contracts, start a workflow run that reads them in parallel and combines the findings. Review one or two contracts yourself, without a run.",
    multiagent={"type": "multiagent_20261001", "workflows": {"type": "enabled"}},
)
```

This prompt covers both cases: larger batches go to a run, and one or two contracts stay with the agent.